`memory-seed/postmortem-conventions.md` is a seed file in "Ship Your First Managed Agent", a workshop sample in the GitHub repository anthropics/cwc-workshops. It lists a team's conventions for postmortems, the write-ups produced after an incident, and belongs to the workshop's fictional e-commerce on-call scenario. The workshop is built in four parts on Claude Managed Agents. Part 3 adds memory stores, namely team history and the agent's own notebook, so that the workshop's SRE Agent recognises patterns and follows team conventions. The sample is not maintained and does not accept contributions.